**Pasting tool output into the user's text keeps my loop simple. Any downside?**

*I've got async tools on the Claude API. When something finishes, I append its output as ordinary text.*

Change that. Tool output belongs inside `tool_result` blocks, not in plain user `text` blocks and not in `system` prompts. The output can carry text from sources outside your control, which an attacker may have seeded with instructions.

Regard all of it as untrusted: a call's first result, its late result (the one that arrives well after the call), and whatever any other tool returns while a call is running. Following this practice lowers the risk of prompt injection but doesn't remove it, so risky steps such as deploys, refunds and payments still need enforcement in your own code.